**Q: First time using Claude from a Google Colab notebook! I'm doing the MongoDB RAG tutorial. How do I connect, and where does the key come from?**

You need a Claude API key, which you get from the settings page on the official Anthropic website. The Claude Cookbook tutorial "How to build a RAG system using Claude and MongoDB" (March 2024) reads that key from Google Colab secrets under the name `ANTHROPIC_API_KEY` and creates a client with the `anthropic` Python library:

```python
from google.colab import userdata
import anthropic

client = anthropic.Client(api_key=userdata.get("ANTHROPIC_API_KEY"))
```

The `userdata` object gives the notebook access to values stored in Colab secrets. The resulting `client` provides the methods for handling messages and accessing Claude models.